# Practice problems: what a Claude Tag channel removal does

Each problem involves a Slack channel declared as an `anthropic_beta_claude_tag_slack_channel` resource in Anthropic's Terraform provider. The provider works through the Claude Tag API, a beta API offered only to Claude Enterprise organizations.

**Problem 1.** The workspace resource sets `enabled = true`, which turns Claude on in every channel that has no value of its own. An engineer wants Claude silent in one channel and proposes destroying that channel's resource. Does this meet the goal?

*Answer.* No. A removed channel inherits whether Claude is on, so Claude can come back. The resource should stay, with Claude turned off in its settings:

```hcl
resource "anthropic_beta_claude_tag_slack_channel" "random" {
  slack = {
    workspace_id = "T01ABCD2EFG"
    channel_id   = "C0123456789"
  }

  settings = {
    enabled = false
  }
}
```

**Problem 2.** A channel was set up long before the team adopted Terraform and was imported later. Someone argues that destroying the resource is safe because Terraform didn't create the channel. Is that right?

*Answer.* It isn't. Who set the channel up makes no difference. Destroying the resource removes the channel from Claude Tag and deletes its settings, sessions, memory and other Claude Tag data, with no way to undo it.

**Problem 3.** The team does decide to remove a channel but wants to keep some of its transcripts. When should it export them, and which identifier ties them to the channel?

*Answer.* The export comes before the resource block is deleted and the final `terraform apply` runs. Transcripts name the channel by its agent ID, so that is the value to match.